Priya runs IT for an engineering consultancy on the Claude Enterprise plan. Every few weeks she posts a reminder asking staff to stick to certain Claude models and to stop picking the heaviest response setting for small tasks. The reminders get ignored.

Model access settings replace the reminders with real controls. They decide which Claude models members can use, and they cap the effort level (how much computation goes into each response) that members can select on each model. Priya can apply them to the whole organization or to specific custom roles.

The settings are available for Enterprise plan organizations and are found in Organization settings > Models. Primary Owners and Owners can manage them, and so can members whose custom role grants the Identity & Access permission. Priya needs to be in one of those three categories.